A business student preparing for an internship interview at an advisory firm keeps hearing that analysts there use an AI tool made for their industry rather than a general chatbot. She wants to know what kind of company builds such a thing and what it runs on.

One example is Rogo, an AI platform built specifically for finance. Anthropic's customer Q&A, titled "How Rogo evaluates frontier models for institutional finance," lists Rogo as a startup in the software industry, located in North America, and names the Claude Platform as the Anthropic product it uses. The Q&A is an interview with Strib Walker, Rogo's Head of Product, who said the company's work, in plain terms, is to help institutions operationalize AI inside their firms.